**Do old subagent worktrees pile up forever in Claude Code, or does something clean them?**

Something cleans them. Claude Code runs a periodic sweep that removes the worktrees Claude created for subagents and for background sessions once they are older than your `cleanupPeriodDays` setting. A worktree from a session you started yourself can come under the sweep as well: when you background a `--worktree` session, its worktree becomes a background-session worktree that the sweep can remove. Age alone doesn't guarantee removal. The sweep leaves a worktree in place in certain cases, such as when it holds changed or untracked files or unpushed commits. Gitignored files don't count as work, so copy out any you need.